Controls for host-only features should not appear in an iOS Zoom app simply because the start call was made. The app is meant to confirm the permissions for those features and show the controls afterwards. This validation follows the start path call and closes the "Start (host)" sequence of the iOS Join/Start Pattern, which the Zoom plugin for Claude includes in its Meeting SDK skill in anthropics/knowledge-work-plugins.